**I'm new to Anthropic's Agent SDK demos. Does the research agent have a ready-made way to size up a company and its rivals?**

Yes. The research-agent demo in Anthropic's GitHub repository anthropics/claude-agent-sdk-demos includes a slash command for this: `/competitive-analysis <company>`. A slash command is a shortcut, typed with a leading slash, that runs a prewritten prompt. This one performs a comprehensive competitive analysis on whichever company or product you name after it.

The command is defined in a Markdown file at `research-agent/.claude/commands/competitive-analysis.md`, so that is the place to read exactly what it asks the agent to do. The demo itself is a multi-agent research system in which a lead agent delegates work to specialized subagents.